**The `status` field of a dream**

`status` tells where a dream is in its lifecycle. A dream is the Claude API's asynchronous job for reorganizing a memory store from past sessions, started with the beta endpoint `POST /v1/dreams`. In the create response, `status` is `pending` and `outputs` is an empty array:

```json
{
  "status": "pending",
  "outputs": []
}
```

This excerpt shows only those two fields. The caller keeps polling the dream until `status` reads `completed`, `failed`, or `canceled`. All three are final, and a dream that has reached one never changes status again.